**Self-check: true or false about the browser toolset**

Each statement concerns the browser toolset, a beta feature of Anthropic's Python and TypeScript SDKs that lets Claude act in a web browser through your driver.

**1. Setting `file_upload` to enabled in `configs` lets Claude upload a file by path.**
False. Without a `file_policy` (`filePolicy` in TypeScript), the SDK rejects each upload that supplies a path or a document ID. Enabling the member also requires a `confirm` callable.

**2. `BetaNodeFilePolicy` confines uploads for a browser hosted elsewhere.**
False. That class and Python's `BetaLocalFilePolicy` look at the filesystem where the SDK process runs. A remote browser that doesn't share it gains nothing and should follow the setup for remote and hosted browsers.

**3. You should prepare the download directory yourself.**
True. Create it with mode `0700` and mount it `noexec,nosuid,nodev`. Also keep it inaccessible to Claude's other tools, a shell or a file tool for instance.

**4. Once a download completes, the agent should load it into the conversation so Claude can continue.**
False. Neither reading a downloaded file into the conversation nor running it should happen until a person has chosen to allow it.

**5. A Kubernetes NetworkPolicy stops a page from reaching the browser's DevTools port on loopback.**
False. Rules enforced outside the container, a cloud firewall included, cannot observe loopback traffic within it. With only such rules in place, a page can reach any local listener. The DevTools port would reveal which tabs are open and the controlling address for each.